**Usage credits on seat-based Claude Enterprise plans**

Usage credits allow team members on a seat-based Claude Enterprise plan to continue working after they reach the limits included with their seat. Seat-based plans are the legacy plans with Standard and Premium seats, where a flat monthly fee per seat covers a usage allowance. These seat types apply only to organizations provisioned with them before the transition to usage-based billing.